The office administrator at a three-lawyer firm asks where on disk the client files from the contracts plugin end up. The commercial-legal plugin from Anthropic's claude-for-legal repository keeps all matter data under one directory:

```
~/.claude/plugins/config/claude-for-legal/commercial-legal/
```

At the top of it sits `CLAUDE.md`, the practice-level practice profile. Beside that file is `matters/`, which holds one `<slug>/` folder for each matter, where a slug is a short name such as `acme-msa-2026`. Closed matters sit in `matters/_archived/<slug>/`, readable but not active. So an open engagement named `zenith-renewal` lives at `matters/zenith-renewal/`, and once the `matter-workspace` skill closes it, the administrator will find it at `matters/_archived/zenith-renewal/`.